**Q: Odd one: why does the international-expansion skill want to know who a foreign hire's manager will be? That seems like a pure org-chart matter.**

It has legal consequences in some places. In Anthropic's employment-legal plugin, the international-expansion skill has legal ask HR/Total Rewards who the person's day-to-day manager will be, and whether that manager is local or remote from HQ. The skill's reason is that the answer affects the employee-representation analysis and the employment agreement terms in some jurisdictions. It does not name those jurisdictions, since it holds no country-specific employment law and routes every country through an outside-counsel briefing. The question sits with the HR asks, and HR is required before an offer is made.